`paths-ignore: [claude-lock.json]` prevents a GitHub Actions workflow that runs the Claude CLI's `ant apply --yes .` on pushes to `main` from being restarted by its own lockfile commit. The commit step exits early if the lockfile is unchanged, and it rebases before pushing because `main` can move during the apply.

```yaml
on:
  push:
    branches: [main]
    paths-ignore: [claude-lock.json]
```

```bash
git diff --quiet claude-lock.json && exit 0
git config user.name "github-actions[bot]"
git config user.email "github-actions[bot]@users.noreply.github.com"
git commit -am "Update claude-lock.json [skip ci]"
git pull --rebase
git push
```